**What Claude's Mobile app restriction does not cover**

The Mobile app restriction setting for Claude Team and Enterprise organizations governs whether members reach the organization from the Claude mobile apps. It doesn't affect Claude on the web, and that includes Claude opened in a phone's browser. Claude Desktop is also unaffected. Push notifications may still arrive.